# Who controls the Compliance API switch

The Compliance API exposes an organization's activity records under `/v1/compliance/*`. Before any call works, someone with the right role has to enable it, and that role depends on how the organization is structured.

A Claude Enterprise deployment has a parent organization with other organizations linked beneath it. Its primary owner enables the Compliance API once, and the change applies to every linked organization together. Where Centralized Management is in use, the task belongs to an owner of the parent organization. A standalone Claude Console organization, meaning one with no parent, works differently: if it is eligible, an organization admin enables the API.

The same admin role can reverse the decision under one condition. In a standalone Claude Console organization that does not have Enterprise Frontier Safeguards, an organization admin can switch off the **Compliance API** toggle. Switching it off creates a permanent gap, since activity that goes unrecorded during the off period cannot be recovered afterward.

The gap affects only the off period. Events captured before the toggle was switched off stay in place, and recording picks up again as soon as the Compliance API is turned back on.

The switch itself leaves a trace. The Activity Feed, which is the record of who did what and when in the organization, receives an `org_compliance_api_settings_updated` activity whenever the API is turned off or back on in Claude Console. That entry shows who made the change and at what time. It is one of two exceptions to the pause in recording; Access Transparency events are the other.